**What `temperature` and `top_p` values should I pick for Claude when calling it with the OpenAI SDK?**

Send neither. Omitting both fields avoids two separate problems in Anthropic's OpenAI SDK compatibility layer.

The first is a hard failure. On Claude 4.7 and later models and on Claude Mythos Preview, a `temperature` below 1 returns a 400 error, and so does any `top_p` other than `0.99`.

The second concerns the text watermark on Claude's generated text. Depending on the model, a request that sets `temperature` or `top_p` to something other than the Claude API's default might produce text that doesn't carry the watermark. Anyone who relies on the watermark should leave out both parameters.